**Failures without a clear error after February 16, 2027**

A script, CI job or runner that uses Claude's auto mode may fail after February 16, 2027 if it was not updated in time, and in some cases there may be no clear error to explain why. Losing access to auto mode is also possible. The cause is the move to required server-side safety checks and the end of client-side ones. Anthropic stated this risk on December 18, 2026, in the notice "Auto mode changes on February 16, 2027".